Finding the real name of a batch column in an AnnData object starts with printing `adata.obs.columns.tolist()` and scanning the output for names that include "batch" or "sample". The scvi-tools skill in Anthropic's bio-research plugin recommends this search, in its troubleshooting guide, whenever the name given to scvi-tools does not match any column in `adata.obs`. That mismatch is what lies behind a `batch_key` or `labels_key` not being found.